A team lead, Ines, is scheduling a small meeting-integration project for two contractors. She asks which single bug is most likely to swallow their time unnoticed, so she can warn them on day one.

The authors of the zoom-meeting-sdk-windows skill, found in the partner-built Zoom plugin in Anthropic's knowledge-work-plugins GitHub repository, answered that from their own work with the Zoom Windows Meeting SDK. The missing Windows message loop, they wrote, "was the hardest bug to find during development," and it took them about 2 hours.

Its symptom is callbacks that never fire, because the SDK requires a `PeekMessage()` loop. Ines can have both contractors read the skill's `troubleshooting/windows-message-loop.md` guide before they write their event handlers. It covers why the loop is needed, how to implement it, and how to diagnose callback problems.